Estimating the cost of a workload that uses batching or prompt caching takes more than a model's base input and output prices. Batch API requests are 50% off, and cache writes and cache reads have rates of their own. On Claude Haiku 4.5, a 5-minute cache write costs $1.25 per million tokens, a 1-hour cache write $2, and a cache read $0.10. Cache read prices vary between Claude models, so those numbers should not be carried over to another one. The complete list is on the Pricing page of the Claude Platform documentation.